# Self-test: Claude Agent SDK for TypeScript, versions 0.3.228 to 0.3.238

**1. After an upgrade, a `switch` over `ExitReason` stops compiling. What is a likely cause?**
The code has an explicit `case` for `bypass_permissions_disabled`. Version 0.3.234 removed that value from the type because it was unused and never emitted. Only compilation breaks, and the runtime is unaffected.

**2. An agent changes directory inside a shell command and pushes three branches. What do the `vcs_state_changed` events show on 0.3.238?**
There are three push events, since 0.3.238 changed pushes to emit one event per pushed branch. The `branch` field is filled from the pushed ref, which 0.3.232 introduced. The reported directory is the one the shell finished in, inner `cd` included, which dates from 0.3.234.

**3. What does `effort: null` mean on a `system`/`init` message?**
No effort level is sent. Version 0.3.234 added this optional field to `SDKSystemMessage` to report the session's applied effort level, and it is set on Remote Control bridge init frames.

**4. How can a Remote Control client hide commands meant for a terminal?**
It reads `terminal_slash_commands`, which version 0.3.229 added to the system init message for that purpose.

**5. Do Agent tool results include output token details?**
Yes. Version 0.3.228 started carrying `usage.output_tokens_details` through in `AgentOutput`, the type of the Agent tool's result.